**One slow call needs extra instrumentation, but my Python client is shared across the app and I'd rather not touch it. Options?**

Use `with_middleware()` from the Anthropic Python SDK. It returns a copy of the client carrying the added middleware (a function that runs around requests and responses), and the original stays as it was.

```python
client = Anthropic(middleware=[logging_middleware])

message = client.with_middleware(timing_middleware).messages.create(
    model="claude-opus-5-6",
    max_tokens=1024,
    messages=[{"role": "user", "content": "Summarize this report."}],
)
```

Here `logging_middleware` and `timing_middleware` are functions you defined. This call runs both of them, while other requests through `client` run only the logging one. Do not close the copy, because it shares its HTTP client with the original.